Two engineers on a tax-preparation chatbot disagree. One wants to add "Think carefully before responding" to the system prompt for Claude Sonnet 5.6, and the other believes it will only slow the product down. Each has a few screenshots as evidence.

The bot uses adaptive thinking, in which Claude determines for each request whether to think and how much. The way to settle a change to that behavior is to measure it before it ships. They should take one set of requests, run it with the new line and again without it, and compare four things:

- how often Claude thinks
- output tokens
- latency
- answer quality

For the amount of thinking, each Messages API response reports `usage.output_tokens_details.thinking_tokens`. The same side-by-side run applies if they change the effort level instead of the prompt.